After letting Claude save personal details at work, a copywriter on his agency's Claude Team plan notices an entry about his religious observances that he no longer wants kept. He drafts a message asking the account owner to remove it.

The owner can't help, because owners of Team and Enterprise organizations can't view or edit a user's individual memories. Once a member has opted in to sensitive topics in memory (areas such as health, religious beliefs or politics), that member controls their own sensitive memories. The copywriter can view and delete individual entries himself: in Settings > Your Claude he selects "Manage" next to Your memory (or opens Settings > Memory in the older layout), picks the topic and selects "Delete". He can also turn sensitive topics off to stop Claude from saving new ones.